# Avoiding duplicate Zoom RTMS connections

Connecting twice to one Zoom RTMS stream is prevented by tracking each `rtms_stream_id` as an active session and skipping any ID that is already tracked. For a new ID, the code records the session and connects to signaling at the address in `server_urls`; both fields come from the webhook's `payload.object`. This logic sits in `handleRTMSStarted`, a function in the Zoom plugin's SDK-free RTMS example in anthropics/knowledge-work-plugins, which the webhook route calls for started events (listed in `RTMS_EVENTS`):

```javascript
if (RTMS_EVENTS.includes(event)) {
  handleRTMSStarted(payload.object);
}
```